# Questions and answers: uploading loose plugin files and finding plugins afterward

These answers concern the Plugins API, which Claude Enterprise organizations call with an Enterprise Admin API key. Claude Console organizations and organizations with HIPAA readiness enabled do not have it.

**Must a plugin be zipped before upload?**
No. `POST /v1/organizations/plugins` also accepts one multipart part per file, provided each part's file name is the file's path within the plugin. The manifest goes up as `.claude-plugin/plugin.json`; named only `plugin.json`, it is not found.

**How does the Python SDK set those paths?**
Through `(filename, file)` tuples. Without the tuple, only the base name is sent. Here `manifest` and `skill_md` are files opened in binary mode:

```python
plugin = client.organization.plugins.create(
    files=[
        (".claude-plugin/plugin.json", manifest),
        ("skills/account-research/SKILL.md", skill_md),
    ],
    marketplace_id="marketplace_01Lp8uM5qS1yG6tV3aW4kQ7r",
)
```

**What if my upload tool cannot set a path?**
Send the whole plugin as a single archive.

**How do I see what a marketplace holds now?**
Call `GET /v1/organizations/plugins` with the `marketplace_id` filter. Adding other filters, such as `owner_type` (`organization` or `user`) or an RFC 3339 bound in `created_at[gte]`, `created_at[gt]`, `created_at[lte]` or `created_at[lt]`, narrows the result, since filters are joined by AND.

**Will `created_at[gt]` show everything added since my last check?**
Not reliably. A plugin might join the list with a `created_at` that predates your last listing. Compare the `id` values of the full list against those you saw earlier.

**Can I find plugins of a member who has left?**
Yes, filter by `owner_user_id`, an ID prefixed `user_`. If it matches nothing in the organization, you get an empty page and no error.